The MCP Server Evaluation Guide in Anthropic's mcp-builder skill, which covers writing question-and-answer tests for MCP servers, treats a question as poor when its answer is a list. Its example is:

```xml
<qa_pair>
   <question>List all the repositories that have Python as their primary language.</question>
   <answer>repo1, repo2, repo3, data-pipeline, ml-tools</answer>
</qa_pair>
```

The items could be returned in any order, and an LLM might format them as a JSON array, comma-separated text or newline-separated text. That makes the answer difficult to verify with direct string comparison. The guide recommends asking instead for a specific aggregate, such as a count, or a superlative, such as most stars.